A developer building a data-pipeline repair agent wrote code that makes the working model summarize its progress, then sends the summary to a stronger model for review. The summaries keep leaving out the error message that mattered.

The advisor tool on the Messages API (beta header `advisor-tool-2026-03-01`) removes that step. The executor, the model doing the task, calls the advisor with no parameters. Its history is forwarded automatically: the task, every tool call and every result. The model choice belongs in the tool definition, shown here in Python:

```python
tools = [
    {
        "type": "advisor_20260301",
        "name": "advisor",
        "model": "claude-opus-5-6",
    }
]
```

The executor emits a `server_tool_use` block, Anthropic runs the advisor server-side, and guidance returns in an `advisor_tool_result`. Since the advisor reads the transcript itself, the developer can drop the summarizer.